**My understanding is that skills from MCP servers stay off on Claude Team and Enterprise plans unless an admin opts in. Can we count on that permanently?**

That default has an end date. On January 21, 2027, MCP skills, meaning skills that an MCP server serves to Claude Code, turn on by default for Team and Enterprise members who sign in with `/login`. Until that date they are off until the organization turns them on.

One group is excluded from the change: the default stays off for organizations with a compliance setting such as HIPAA, zero data retention, or customer-managed encryption keys. Other Team and Enterprise organizations that want the skills kept off need to change their settings before January 21, 2027.